`aws sts get-caller-identity` succeeds on the laptop of a developer building a genealogy research helper, and the Python SDK is installed. She asks what remains before she can call Claude on Amazon Bedrock.

Working credentials are one step, and requesting the models is another. In the AWS Console she goes to Bedrock > Model Access and requests access to Anthropic models:

```text
https://console.aws.amazon.com/bedrock/home?region=us-west-2#/modelaccess
```

That link opens `us-west-2`. Region matters because the Anthropic models on offer vary from one AWS region to another. AWS keeps the latest information in its documentation on model availability by region, at https://docs.aws.amazon.com/bedrock/latest/userguide/models-regions.html. If she picks a Covered Model such as Claude Opus 5.6, she must also meet its 30-day data retention requirement or qualify for zero data retention.